An Enterprise plan with single sign-on (SSO) set up for Claude is the condition under which an organization can get Anthropic's managed Claude app for iPhones and iPads handled through Microsoft Intune. Employees use that company SSO, together with Microsoft, when they sign in. The app with this availability, announced in the Claude changelog on October 5, 2026, is Claude for Intune.